At a logistics company, the list of models that developers may use leaves out Claude Sonnet 5. Ravi has heard that Sonnet 5 normally vets the commands Claude runs unattended, and he wonders what checks his commands now.

Claude Code's auto mode sends actions to a classifier model for review, with Sonnet 5 as the default. Claude Code has a fallback model for Ravi's case. It applies when Sonnet 5, or the model set in `ANTHROPIC_DEFAULT_SONNET_MODEL`, is unavailable from the provider or excluded by a model policy. The fallback is the session's own model, so the model Ravi is working with also does the classifying. In a Fable session, the fallback is an Opus model instead. To see which model was used, he can start a session with `--debug-file` and search the log for `classifier_request_started`.